**Worked example: preparing a multi-client report with Business Context Skills - Automations.app**

Suppose an analyst at an agency has to build one report from several clients' accounts. The analyst has added Business Context Skills - Automations.app, a plugin from the Claude marketplace. The scenario and the order of steps here are illustrative, while the skill capabilities are those given in the plugin's listing.

**Problem 1: the accounts are not organized.** The analyst has a list of source accounts but no clear picture of where each belongs. The skill `business-context-account-mapping` fits this problem, since it builds a safe mapping that covers businesses, client workspaces, source accounts, properties and permitted reporting groups.

**Problem 2: the figures use different currencies and clocks.** One client's numbers are in a different currency from another's, and their days end at different times. Here `business-context-currency-timezone` applies. It sets out which currency the report uses, the FX (foreign exchange) source and its date, the time zone and the calendar cutoffs, and it does not silently combine metrics that are incompatible.

**Problem 3: two notes disagree about a target.** The analyst finds two versions of the same target with different start dates. The skill `business-context-conflict-freshness` audits business definitions, targets and notes for conflicts of scope, approval, version and effective dates, and drafts a plan for resolving them.

After these three steps the analyst holds an account mapping, a specification of currency and time conventions, and a draft resolution plan for the conflicting target.